An admin claiming promotional credits for Claude Code Review, or otherwise enrolling the organization in a promotion, is logged by the Claude Compliance API as `claude_code_review_promo_enrolled`. Repository-level changes in the `GET /v1/compliance/activities` feed are split by action: adding gives `claude_code_review_repository_added`, removing gives `claude_code_review_repository_removed`, and reconfiguring gives `claude_code_review_repository_updated`. Switching Claude Code Review on or off for the org gives `claude_code_review_config_updated`.